Seat changes on a Claude Team plan affect its pooled monthly Claude API credit after a delay. Seats added to the plan count from the next billing month's credit. Seats that are removed stay on the plan until it renews, so the credit might be lower after that renewal. Through any change, the pool stays capped at $500 USD.